On June 19, 2026, the office manager of a small accounting software company read that employees could get their Claude tool links set up for them automatically. His company was on the Claude Team plan, and he wondered whether it qualified and whether he could start right away.

It did qualify, with one condition. Enterprise-managed auth, Anthropic's way for admins to provision MCP (Model Context Protocol) connectors through an identity provider, launched on June 18, 2026 in beta for customers on the Claude Team and Enterprise plans. Those customers had to apply for access to get started, and Anthropic pointed them to its Help Center to learn more. The beta status later changed: an Anthropic update dated August 24, 2026 said the feature was generally available.